# Triage notes: three flagged edits in a Claude preserved-thinking audit

An audit of a chat harness on the Claude API looked for edits to history that had already been sent. Such edits matter because a `thinking` block's `signature` records the conversation before it, and a replayed block fails the prefix check once that earlier content changes. The audit flagged three items, and each got a different verdict.

**Item 1: an operator deleted a pasted database password from turn 4.** Verdict: keep the change. Safety and privacy rank above preserved reasoning, so this removal is not a defect to revert. Confirm that it was complete. The password must be gone from every message and summary that held it, and from `system` and `tools`. If a compaction block captured it, that block is deleted and the conversation continues from a summary the team writes.

**Item 2: after that deletion, the session switched to `prefix_mismatch_behavior: "drop_block"` and nothing else was touched.** Verdict: unfinished. That setting keeps requests succeeding while the old blocks remain in the saved history. Any of them may repeat the password, and nobody can read or edit what is inside. Delete each `thinking` and `redacted_thinking` block that follows turn 4. Had the password been in `system` or `tools`, all such blocks would go.

**Item 3: a background job masks key-like strings in stored turns after they were sent.** Verdict: change the design. Routine redaction should run before a turn is first sent to Claude, so the sent version and the stored version match from the start.